To keep a test plan short, the developer of a moving company's quote-email writer permanently crossed out every Claude model and effort combination that seemed too expensive. Nobody had measured tokens for any of them.

In an eval-driven cost search on the Claude API, setting a cell aside (a cell is one model tier at one effort level) is calibrated deferral. The decision rests on a cost projection: the tier's token prices multiplied by a measured token profile that was taken at the same effort as the candidate. Priors alone are never enough. The developer should replace the crossed-out rows with a deferred list that records each projection. When new runs recalibrate the projections, any deferred cell that now projects under the incumbent's cost, the cost of the configuration most recently promoted for passing the quality floor, is re-admitted to the search.